A workshop facilitator wants a timeline of each Zoom session showing who came and went, who was speaking, when slides were shared and when cameras switched on or off. Her developer, Sam, needs the codes for those moments.

They are in RTMS_EVENT_TYPE, the Zoom RTMS enum of event kinds, documented in the partner-built Zoom plugin for Claude. Arrivals and departures are 3 PARTICIPANT_JOIN and 4 PARTICIPANT_LEAVE. A new active speaker is 2 ACTIVE_SPEAKER_CHANGE. Screen sharing begins with 5 SHARING_START and ends with 6 SHARING_STOP. A camera turned on is 8 PARTICIPANT_VIDEO_ON, and a camera turned off is 9 PARTICIPANT_VIDEO_OFF. Two more concern the data itself: 1 FIRST_PACKET_TIMESTAMP means the first packet was received, and 7 MEDIA_CONNECTION_INTERRUPTED means the connection was interrupted. The value 0 is UNDEFINED, the default.